**`Only recent sessions that ran on Amazon Bedrock are listed.`**

This notice can appear with the `/resume` list in a Claude Desktop SSH remote session when a saved session is missing from it. The possible causes are that the folder has many newer session files, or that the session's file is over 64 MiB, is too slow to check, or holds another provider's reply. Have the user resume that session in a terminal on the host.